A backend developer at a publishing company calls Claude through the Messages API and heard that agents can now reach servers on a private network. She had three questions: did it work with the API she uses, could she set it up herself, and could she start today?

The feature is MCP tunnels, which let agents reach Model Context Protocol (MCP) servers inside a private network without exposing them to the public internet. Anthropic said in its May 26, 2026 recap of Code w/ Claude London that MCP tunnels are supported in both Claude Managed Agents and the Messages API, so her integration qualifies. They are managed from the Claude Console by organization admins, so she would need one of her organization's admins. MCP tunnels were announced as a research preview, with access by request.